An application already running on `claude-haiku-4-5-20251001`, `claude-sonnet-4-6`, `claude-opus-4-5-20251101`, `claude-opus-4-6`, `claude-opus-4-7` or `claude-opus-4-8` can show users a streamed summary of Claude's reasoning without changing models. The same holds for `claude-haiku-5-5`, for `claude-sonnet-5`, `claude-sonnet-5-5` and `claude-sonnet-5-6`, and for `claude-opus-5`, `claude-opus-5-5` and `claude-opus-5-6`. It also holds for `claude-fable-5`, `claude-fable-5-1`, `claude-fable-5-2`, `claude-mythos-preview`, `claude-mythos-5`, `claude-mythos-5-1` and `claude-mythos-5-2`. These twenty IDs make up the supported list for streaming thinking summaries on the Claude API. With `claude-opus-5-6` and `claude-sonnet-5-6`, the summary is delivered only when reasoning is complete.